**Same level name, different amount of thinking**

A team settled on a thinking level while using Claude Opus 5.5 and copied it unchanged into requests for Claude Opus 5.6. The value is the same, but the amount of thinking it yields isn't, so the earlier tuning can't be assumed to carry over. The team should treat `medium` as the new starting point, run its own tasks at multiple levels without skipping `low`, and weigh quality against tokens and per-task cost before fixing `output_config.effort` again.